**Support wants to look up a conversation by ID**

A dog-training app reaches Claude through Microsoft Foundry and lets the server hold each chat between turns. An owner complains about odd advice, and a support engineer with only a response ID asks for a way to fetch that chat.

The app uses message threads (beta, header `message-threads-2026-08-12`). They are available on the Claude API, Claude Platform on AWS, Claude Models on Google Cloud (Anthropic managed), and Claude in Microsoft Foundry. There is no API to list, read, or delete a thread, so the ID can't retrieve a transcript. Its role in a thread is as the `previous_message_id` of the next turn.

To give support something to read, save each conversation in the app's own database. With the Python SDK's thread helper, `thread.messages` holds the full conversation and `thread.previous_message_id` holds the response `id` that the next turn continues from.